**Zero data retention (ZDR) and user profile links**

Zero data retention (ZDR), when offered to end customers through a cloud platform that provides Claude, adds a planning step to user profile setup. User profiles attribute requests to end customers, and some platforms require linking a cloud account or project to the organization that holds them. A business offering ZDR should plan how to separate traffic with its Anthropic account team before making any such link. The order matters because an account or project can't be unlinked on your own.